**Our team uses Claude Fable 5.1 today and just got verified for Claude Mythos 5.1. We already read the Fable 5.1 system card. Do we have a second one to go through?**

No, you have already read it. Anthropic published a single system card for the pair, at https://www.anthropic.com/claude-fable-5-1-mythos-5-1-system-card, and it covers Claude Mythos 5.1 as well as Claude Fable 5.1. A system card is the document that sets out a model's safety evaluations and deployment decisions.

Claude Mythos 5.1 (`claude-mythos-5-1`) is the same model as Claude Fable 5.1, with identical specifications and pricing. The difference is access: Mythos 5.1 is available only to organizations verified through Anthropic's verification programs, such as the Cyber Verification Program.